`setting_filter` is the resource name in the granular OAuth scopes for Zoom Mail email filters, as recorded in the granular scopes reference of the partner-built Zoom plugin in Anthropic's knowledge-work-plugins repository. `email:write:setting_filter` creates a filter, `email:read:setting_filter` gets a specified filter, and `email:delete:setting_filter` deletes one. Listing filters has its own resource name, in `email:read:list_setting_filters`. Each of the four scopes is also listed in an `:admin` form, such as `email:read:list_setting_filters:admin`.